**Worked example: from a Slack thread to a reviewed pull request with Claude Code**

Suppose an engineering team uses Claude Code, the coding agent that Anthropic offers to organizations. Its admins have set baseline permissions, and those managed rules take precedence over any rules the developers add.

**The report.** A tester describes a bug in a Slack thread, and two engineers reply with details. One of them tags @Claude in the thread. A feature request could be handed off in the same way.

**The work.** Claude reads the whole thread, so the engineers' replies are part of what it has. It then works through the task in stages. Claude Code reads the entire codebase, which helps if the bug spans several files, and the same full context helps with legacy migrations. Writing code, creating tests and opening pull requests are all within its scope. If the team has added the optional security guidance plugin, that plugin reviews the code Claude writes as it goes.

**The result.** Claude posts the pull request back in the thread. Everything remains in the channel history, where the team can see it.

**The review.** The team has chosen this repository for Code Review, which can check pull requests automatically in selected repositories. For code the team already has, Claude Security (beta) finds issues and suggests fixes.

**The follow-up.** An engineer wants a related check to repeat without a new request each time. Claude Code's beta feature for recurring work lets her save a prompt, the repositories and the plugins once. Claude Code runs them in the cloud on a schedule, from an API call, or when a GitHub event fires. Each run is a full session that she can open, follow and steer.